Handling a sales pipeline and customer relationships directly through AI, using natural language for everyday sales and customer relationship management (CRM) work, is what one Claude marketplace listing says its connector offers. The listing belongs to Bigin by Zoho CRM, also called the Zoho Bigin connector, and it names day-to-day sales and CRM workflows as an area the connector supports.